QA issues and QC issues are treated as two kinds of problem in the NIH/FDA clinical trial protocol template that comes with the clinical-trial-protocol skill in Anthropic's healthcare repository. Its example of addressing a quality assurance (QA) issue is correcting procedures that are not in compliance with the protocol. Its example for quality control (QC) is correcting errors in data entry. Each site's standard operating procedures for quality management should say who will be responsible for addressing these issues.